# Self-test: predict the cache diagnostics result

In each problem, an application on the Claude API uses prompt caching and sends `diagnostics.previous_message_id` with the prior response's `id`, so that cache diagnostics compares consecutive requests.

**1.** Turn 3 ran on `claude-opus-5-6`. A fallback sent turn 4 to `claude-sonnet-5-6` with everything else identical. Which type is reported?

*Answer:* `model_changed`. The prompt cache is per-model, so a fallback, router or A/B test that swaps `model` breaks it. A cached conversation should stay on one model.

**2.** Model, system prompt and tools are unchanged, but turn 5 uses a different `tool_choice`. Is the result `tools_changed`?

*Answer:* No, it is `unavailable`. The same holds for differences in `thinking`, `context_management`, `output_config`, `output_format` or the set of active `anthropic-beta` headers. These parameters affect the prompt and should remain constant until the cached conversation ends.

**3.** A response that started very quickly contains `"diagnostics": {"cache_miss_reason": null}`. Did the requests match?

*Answer:* Unknown. The comparison had not completed when the response was serialized. This differs from `"diagnostics": null`; regard it as inconclusive and examine the next turn.

**4.** Where in the response does a diagnosed miss appear, and what do these fields of a message say?

```json
{
  "usage": {
    "input_tokens": 42,
    "cache_read_input_tokens": 0,
    "cache_creation_input_tokens": 41850,
    "output_tokens": 210
  },
  "diagnostics": {
    "cache_miss_reason": {
      "type": "system_changed",
      "cache_missed_input_tokens": 41850
    }
  }
}
```

*Answer:* `diagnostics` is a top-level message field beside `usage`, not a member of it. No tokens were read from cache, 41850 were written, and the `system` parameter was the first thing to differ, with an estimated 41850 input tokens falling after that point.